**Q: Am I right that the hosted merchant agent in anthropics/commerce-agents sees the same tool definitions as the other ways of running it?**

Yes. The merchant-mcp-server, which is the MCP server a merchant agent on Managed Agents calls, lists each tool under the registry's description and input schema. As a result, the hosted agent gets the same tool contract as the repository's other two paths. Execution goes through `merchant_agent.executor`, and the server uses one executor per connection. That means there is also one provenance record per connection. Provenance is what read tools such as `search_listings` and `get_pending_changes` record, and what write tools such as `stage_price_update` and `apply_change` then require.